**`ToolError` for a point outside the screenshot**

`ToolError` is the right response to input that a desktop shouldn't honor in the Claude SDK computer toolset (beta, Python and TypeScript). A point beyond the screenshot qualifies, as do a `wait` of several minutes and a very large `repeat` or `scroll_amount`. Your driver refuses the call and leaves the value alone: moving a point into range would click where Claude didn't choose.

```python
from anthropic.tools import ToolError

def check_point(coordinate: list[int]) -> None:
    x, y = coordinate
    if not (0 <= x < 1280 and 0 <= y < 720):
        raise ToolError(f"[{x}, {y}] is outside the 1280x720 screenshot")
```